**Someone with the channel manager role changed Claude's instructions for our Slack channel. Can I pull the text they entered from the audit log? And can I see when that role got the channel?**

You can see the assignment but not the text. For Claude Tag, the organization's audit log, read through the Compliance API, records which settings a channel manager saved from the channel's Configure page, such as the default model, repositories, or channel instructions. It notes which fields changed, not the values entered, so the wording of the instructions isn't in it.

Assignments are recorded whenever a channel is assigned to a channel manager role or removed from it. Each record includes the role and its number of channels before and after.